# Decision guide: which Claude model can cache a prompt of this length?

Prompt caching reuses a prompt prefix across Claude requests, but only when the prompt reaches the minimum cacheable length of the model. Start from the token count of the prompt you plan to cache.

- **Under 512 tokens:** the prompt is below every minimum listed here.
- **From 512 tokens:** Claude Opus 5.6, Opus 5.5 and Opus 5 qualify, as do Claude Sonnet 5.6 and Sonnet 5.5, Claude Haiku 5.5, Claude Fable 5.2, 5.1 and 5, and Claude Mythos 5.2, 5.1 and 5.
- **From 1,024 tokens:** add Claude Sonnet 5, Sonnet 4.6, Opus 4.8 and Opus 4.1.
- **From 2,048 tokens:** add Claude Opus 4.7 and Claude Mythos Preview.
- **From 4,096 tokens:** add Claude Haiku 4.5, Opus 4.6 and Opus 4.5.

Similar names can hide different thresholds. Claude Haiku 5.5 needs 512 tokens and Claude Haiku 4.5 needs 4,096. Claude Mythos 5 needs 512 and Claude Mythos Preview needs 2,048.

**Next, check the platform.** The thresholds apply wherever a model is available on the Claude API, Claude Platform on AWS, Claude Models on Google Cloud (Google managed) and Claude in Microsoft Foundry. Amazon Bedrock (`bedrock-mantle`) is separate because AWS operates it. Its minimums, failure behavior and usage field names come from the Bedrock prompt caching documentation.

**Finally, check lifecycle status.** On the Claude API and the other Anthropic-operated platforms, Claude Opus 4.5 is deprecated and Claude Opus 4.1 is already retired. Those statuses do not set the dates on Amazon Bedrock or Claude Models on Google Cloud (Google managed), which each keep their own retirement schedules.